**Why the position of an edit decides how much cache is lost with Claude**

Two edits of the same size can have very different effects on a cached Claude prompt. Changing a sentence in the last segment leaves everything ahead of it reusable. Changing a sentence in the first segment invalidates that segment and all later ones, even though their text is untouched. Damage never spreads backward to earlier segments. This is the invalidation rule of prompt caching in the Messages API when several `cache_control` breakpoints mark the segments. Mid-conversation edits carry a second risk on models with preserved thinking: a 400 error when thinking blocks are sent back.